A laundromat franchise runs a distinct agent for each of its locations, and a cron job wakes all of them at 6:00. Some calls to the machine-status MCP server fail right away, then succeed when retried at 6:01 with nothing changed.

The pattern fits a limit on workload authorization grants (WAG), the Claude Managed Agents beta feature that lets each agent call an MCP server under its own identity. To get an access token, Anthropic signs a grant, which is a short-lived JWT. Anthropic limits how many grants it signs per minute for an organization. Beyond that limit, calls that need a new token fail until the next minute.

Since each agent gets its own token for each credential, many agents starting together need many grants. Spreading the start times over several minutes reduces the grants needed in any one minute.